Proving each use of Claude internally before taking the experience to clients is the practice that Anthropic's case study calls being "customer zero." The company working this way is World Wide Technology (WWT), a technology solutions provider. Those it builds infrastructure for include Fortune 100 companies, hyperscalers and major telecom carriers, and WWT's integration centers are where much of that infrastructure gets configured ahead of shipping.